**Q: Apart from the project tools and the chat tools, does the Caffeine connector have anything else?**

Three more tools appear in Caffeine's listing in the Claude marketplace: `caffeine_auth_status`, `caffeine_credit_usage` and `caffeine_local_setup`. They sit alongside the project and workspace tools, such as `caffeine_create_project` and `caffeine_list_workspaces`, and the chat and session tools whose names begin with `caffeine_chat_`, such as `caffeine_chat_start_session`. Caffeine is an AI app builder that deploys apps onto the Internet Computer (ICP), and its connector for Claude requires a caffeine.ai account.